Yusuf, a product manager, keeps downloading planning documents from Google Drive so that Claude can use them in a Cowork project on his computer. He can add the Drive items to the project instead, if three conditions hold: his organization deploys Claude Desktop with its own model provider, has turned on the project coordinator, and has set up the Google Drive connector.

He opens **Context** on the project's page, selects **+**, and chooses **Add a Google Drive folder** or **Add a Google Drive file**. A folder can also be added while creating the project.

The project keeps a link to each item, not a copy, and Claude opens the items with Google Drive.